**Who can turn off or mirror the model catalog in Claude Desktop on 3P**

Turning off the fetch of the signed catalog that labels the model picker, or pointing it at a mirror, is possible for only some deployments of Claude Desktop on third-party (3P). Both options exist when the app isn't configured from Anthropic's console. When it is, versions earlier than 20.10192.0 never fetch the catalog, while 20.10192.0 and later do, with neither option available there. In that case the console's own settings about a model win over what the catalog says. The deciding question is whether the organization uses the Enterprise Admin Console.